A team that wants to run the Claude Managed Agents server and its sandboxes on its own Kubernetes cluster first has to get access by contacting its Anthropic account team. Access covers the download of a release archive, which ships a pair of Helm charts for the deployment. The install commands use relative paths such as `kubernetes/server/chart`, so the working directory for all of them is the top level of the extracted archive. This way of running the product is called self-hosted Claude Managed Agents.